# Worked example: an export bug reported by three customers

One sample invocation of the customer-escalation skill, from Anthropic's customer-support plugin, reads:

```
/customer-escalation Data export is missing rows — 3 customers reported this week
```

**Does it warrant escalation?** Yes. Three reports meet the skill's Pattern trigger, which is the same issue reported by 3 or more customers. The other Pattern triggers are a recurring issue that was supposedly fixed and severity that rises over time. The Time triggers are worth checking too: a ticket open beyond its service level agreement (SLA), an unreasonably long customer wait, or normal support channels not progressing.

**How large is the impact?** The skill advises quantifying it where possible on six dimensions.

- *Breadth:* Three customers are known, and the open question is whether the number is growing.
- *Depth:* Are they blocked or inconvenienced?
- *Duration:* How long has it gone on, and how long until it is critical?
- *Revenue:* What annual recurring revenue (ARR) is at risk, and are pending deals affected?
- *Reputation:* Could this become public, and is a reference customer involved?
- *Contractual:* Are SLAs being breached, or are there contractual obligations?

**What does engineering need most?** The skill ranks good reproduction steps as the single most valuable part of a bug escalation. The steps begin from a clean state, naming account type, configuration and permissions. They say "Click the Export button in the top-right of the Dashboard page" rather than "try to export", and they give exact inputs, dates and IDs.

**How often does support follow up?** That depends on the assigned severity. A Medium rating means daily internal follow-up and customer updates every 1-2 business days. High means every 4 hours internally and every 4-8 hours for customers. Critical means every 2 hours internally and every 2-4 hours, or per SLA, for customers.